**Q: My new file for the anthropics/healthcare fraud-detection skill has a really messy header. My instinct is to clean it up before ingest instead of stacking `read_csv` options. Does that match the convention?**

It does. The skill's REFERENCE-DATA.md says that for a messy header you should prefer a `preprocess` hook that emits a clean CSV over piling on `read_csv` options. The dataset itself is registered by appending an entry to the `SOURCES` list in `fetch-reference.js`, with `name`, `url`/`title`, `out`, `note` and an ingest spec of this shape:

```
ingest:{table, glob, opts?, select?}
```

A file whose header is already clean needs only `{table, glob}`.